A developer who adds certain keys to a user or project settings file in Claude Code will see nothing change, because Claude Code accepts those keys only from managed settings deployed by the organization. To find out whether a given key belongs to this group, look at the Scope column of the settings reference index. Two members of the group are the key that restricts which hooks run when set to `true`, `allowManagedHooksOnly`, and the key that limits which of the developers' own permission rules apply, `allowManagedPermissionRulesOnly`.